# An old name on new contents

A construction company's upload checker keeps a list of names it has already approved and waves them through. A project manager then uploads a different document over a stored one, and the checker approves it on sight because the name looks familiar.

The checker receives Inference hooks file frames. Inference hooks are a Claude Enterprise feature, and file checks (beta) ask the organization's AI security server to allow or deny an upload before it is stored or reaches Claude.

When an upload replaces a stored file, `file_name` carries the stored file's name. Everything else in the `file` object describes the new file: `media_type`, `size_bytes`, `sensitivity_labels`, and `content`. No field distinguishes a replacement from a fresh upload, so the server can't branch on that difference.

The approved-name list should go. The server evaluates the labels or content in every frame, whatever name it carries.